**After setup, or after a permission error in Microsoft 365**

When a Microsoft 365 connector tool in Claude fails with a permission error, the useful next step is to learn which Microsoft permissions the organization's Microsoft Entra tenant has actually approved. The same question is worth answering right after setup is finished. On Team and Enterprise plans, Claude can answer it directly through the connector's permission check, which is started by selecting **Test permissions**.